After a 90-minute break, a cached prefix on the Claude API is gone whichever lifetime was bought, and the longer lifetime makes the re-write more expensive. At the other extreme, a conversation that never pauses gains nothing from extra lifetime either: Anthropic found the 5-minute default cheaper by about 15% to 18% on Claude Opus 5.5 and by about 19% on Claude Sonnet 5.5. Both cases mark the limits of the 1-hour prompt cache duration.